**`.claude/security-patterns.yaml`**

`.claude/security-patterns.yaml` adds regex or substring rules to the per-edit pattern check of Claude Code's security-guidance plugin, the scan that runs when Claude writes to a file. The file has a top-level `patterns:` list:

```yaml
patterns:
  - rule_name: internal_api_key
    substrings: ["sk_live_", "AKIA"]
    reminder: "Hardcoded API key prefix. Load credentials from the secret manager."
```

Custom rules run as deterministic string matches alongside the built-in patterns. The YAML format needs PyYAML to be importable, and the plugin does not install it for you.